**Q: I run a small business and keep my accounts at a different bank. Am I right that the Grasshopper Bank connector for Claude is meant only for people who bank with Grasshopper?**

You have the intended audience right. The Grasshopper Bank MCP server, listed as a connector in the Claude marketplace, is described there as "purpose-built for Grasshopper Bank customers." For those customers, it brings their banking data into Claude workflows without switching tools, so someone already working in Claude can ask about accounts or transactions in the same place. The listing makes no mention of customers of other banks.